**Eleven wealth platforms and four more tools**

Eleven custodian, portfolio, planning and CRM platforms can be linked to Claude by an advisory firm: Zocks, Wealth.com, Wealthbox, Vanguard, SS&C Black Diamond, Orion, iCapital, Envestnet, Charles Schwab, BlackRock and Addepar. Four more tools are supported alongside them, namely Box, Docusign, Salesforce and Microsoft 365. Firms whose custodian or CRM is not yet listed are invited to tell Anthropic, which describes the connector directory as still growing. These connections belong to the Claude for Financial Advisors plugin.